After reviewing the offers, a buyer liked none of them and decided to ask again. Down the hall, the person building the customer quote wants to know what cost goes on the line for work sent to an outside shop.

The supplier-bid contract in Anthropic's claude-for-manufacturing plugin answers through the selection record, which stores the buyer's choice in `decision`. The field allows `award`, `split_award`, `no_award` and `rebid`.

When `decision` is `no_award` or `rebid`, the `quote-build` skill creates no sourced line. The outside-processing line stays as it would have been without this sourcing event, and it says that the event is open. The record's `awarded` list is required only for `award` and `split_award`, so these two outcomes supply no awarded break to price from. The quote builder sees the unchanged line and the note about the open event.